**Q: Our leadership team still prints reports on a black-and-white office printer. A colleague says Anthropic's Data Analyst plugin has Claude think about printing when it builds charts. True? And what other general accessibility points does it cover?**

Your colleague is correct. The general accessibility guidance in the plugin's data-visualization skill says to consider printing and poses the question "does the chart work in black and white?"

Two further points in that guidance concern how data is displayed. One calls for sufficient contrast between data elements and the background. The other says to avoid conveying information only through spatial position, and to add labels instead of leaving placement to carry the meaning by itself. The same list sets minimum text sizes of 10pt for labels and 12pt for titles.